**Does the code execution tool have something like a session? My second request needs the CSV that Claude made in the first.**

The closest thing is the container, the sandbox where Claude's code runs. Created files carry over between Claude API requests only if both requests use the same container. The response reports its ID in a top-level `container` object, and you send that ID in the next request's `container` parameter. With the Python SDK:

```python
client = anthropic.Anthropic()
tools = [{"type": "code_execution_20250825", "name": "code_execution"}]

first = client.messages.create(
    model="claude-opus-5-6",
    max_tokens=4096,
    messages=[{"role": "user", "content": "Write the squares of 1 to 50 to '/tmp/squares.csv'"}],
    tools=tools,
)

second = client.messages.create(
    container=first.container.id,
    model="claude-opus-5-6",
    max_tokens=4096,
    messages=[{"role": "user", "content": "Sum the values in '/tmp/squares.csv'"}],
    tools=tools,
)
```

The ID is usable until the container expires, 30 days after creation.